A developer of a weather-analysis agent has it run shell scripts that call a paid forecast service. As a quick workaround, she pasted the service's API key into a file inside the agent's sandbox. She now wants the scripts to keep working without the real key sitting where the agent's commands run.

Self-hosted Claude Managed Agents has environment variable credentials for this case. They let an agent's commands call a service while the sandbox holds only a placeholder. The real value is supplied by the egress gateway, which puts it into the agent's requests. The forecast service receives the real key, and the secret stays out of the sandbox. For the weather agent, she removes the pasted key and supplies it as an environment variable credential, so the scripts work with the placeholder.